**Design note: change control when the Console adds no checkpoint**

*Context.* Our team runs a Linked billing app, the Claude Platform OAuth app type that lets customers link their organizations so that we can bill requests to them. Claude Platform OAuth is in beta, so its behavior can change and it might not suit production use. We pay Anthropic by invoice for our API usage instead of purchasing prepaid credits, which is the arrangement called invoiced billing.

*What the platform does.* Past the testing stage, an invoiced organization's app departs from the standard path on three points. Publication involves no Anthropic review. It requires neither a proven domain nor a homepage. Edits to the live app are saved without a domain check, a confirmation, or a review.

For comparison, when an app from an organization without invoiced billing sends a change to review, **Who can link** returns to **Test users only** until Anthropic approves the change. Our edits never enter that review.

*Moments that take effect at once in the Claude Console.*

| Action | Result |
| --- | --- |
| Publishing the app | Live right away, because Anthropic doesn't review it |
| Clicking **Save changes** on the live app | The change saves |
| Uploading a logo | The change saves |
| Removing a logo | The change saves |

*Decision.* We add our own checks ahead of these actions:

1. A second engineer reads any edit, including a redirect URI edit, before anyone clicks **Save changes**.
2. Logo files get sign-off before upload, since the upload itself saves the change.
3. We publish only when we are ready for any eligible customer to link, as no **In review** period separates publishing from launch.